Functional checks and security checks of Agentforce agents both take the form of structured test suites in the Claude marketplace plugin Agentforce ADLC. Editing or writing test spec YAML, identified as `AiEvaluationDefinition`, is one trigger for the skill responsible for them. Another is running the following command:

```
sf agent test create
```

The skill that authors, executes and analyzes these suites is `agentforce-test`.